Turning a user's facts and media into a single Pinterest Pin follows a set order in the MakeBox for Pinterest plugin for Claude. First the Pin is written, in image, carousel or video form. Next it is shown for approval. Then it is published immediately or scheduled through MakeBox for Pinterest. The component that carries out this sequence is `create-pin`.